**How to have Claude Tag work a pull request until it is ready to merge**

Claude Tag can watch a GitHub pull request from Slack and deal with CI failures, review comments, and change requests as each one comes in. It keeps going until the pull request is ready to merge, and the approving and merging stay with you. The repository has to be one that an admin granted to the channel.

1. **Restrict merging on GitHub first.** If you don't want Claude to merge, turn on branch protection rules that limit who can merge. Those rules bind Claude as well.

2. **Paste the task in the Slack thread.** Name the pull request and the repository, say what to do for each kind of event, and state what "done" means:

```text
@Claude watch your PR #562 in acme/data-pipeline. When CI fails, fix it and push. When a review comment arrives, address it and push. Post here after each push saying what changed and why. Done means CI is green and every comment is addressed. I do the approving and merging.
```

3. **Keep the line that asks for a post after each push.** With it, the thread tells you what changed and why, and you can follow the pull request there instead of opening GitHub.

4. **Keep the last sentence too, but don't rely on it.** "I do the approving and merging" records your intent and is worth including. It remains an instruction that Claude can lose track of, not a control. The branch protection rule from step 1 is what actually stops a merge.

5. **Approve and merge yourself** once CI is green and every comment has been addressed.